Without sponsorship from a working group or the Core Maintainers, a Model Context Protocol (MCP) Specification Enhancement Proposal (SEP) waits outside the SEP process as a draft pull request, with nothing in its `Status` header and the `wg-support-needed` label attached. That wait has a limit of 180 days. A proposal that passes it can still be revived: once someone secures a sponsor and reopens the pull request, it takes the `draft` status. The status applied when the 180 days run out is `dormant`.